**Q: Which documents should I have open before sending PHI through a Claude API feature? Is the eligibility table enough?**

The feature eligibility tables aren't enough by themselves. Read the HIPAA Implementation Guide at trust.anthropic.com/resources too before protected health information (PHI) goes through a feature. Your signed Business Associate Agreement (BAA) is the official record of which features are covered, and the guide shows covered features along with configuration and compliance requirements.

The extra step matters because eligibility for zero data retention (ZDR) and coverage under your BAA are separate things. Take the web fetch tool: the tables rate it "Yes" for ZDR and "No" for HIPAA, and the guide marks it as not covered.